# Worked example: returning a Plugin to its marketplace default

An administrator of a Claude Enterprise organization once gave the organization-owned Plugin `plugin_01JyHfbRkZvD1gW7oTqXc3Ne` an organization-wide installation setting and now wants that setting gone. The operation for this in the Claude Plugins API is Remove Plugin Installation Setting, a `DELETE` on `/v1/organizations/plugins/{plugin_id}/installation_settings/{target}`. It deletes a Plugin's own setting either for the entire organization or for a single RBAC Group.

She fills in the two path parameters first. The value with the `plugin_` prefix goes in `plugin_id`. For `target` she uses the literal `organization`; had she wanted to clear one group's setting, she would have put that group's `rbac_group_` ID there. Her Admin API key is in `ANTHROPIC_API_KEY`.

```bash
PLUGIN_ID=plugin_01JyHfbRkZvD1gW7oTqXc3Ne
TARGET=organization

curl https://api.anthropic.com/v1/organizations/plugins/$PLUGIN_ID/installation_settings/$TARGET \
    -X DELETE \
    -H 'anthropic-version: 2026-10-21' \
    -H "Authorization: Bearer $ANTHROPIC_API_KEY"
```

The server answers 200:

```json
{
  "plugin_id": "plugin_01JyHfbRkZvD1gW7oTqXc3Ne",
  "target": {
    "type": "organization"
  },
  "type": "plugin_installation_setting_deleted"
}
```

This body is a `BetaDeletedPluginInstallationSetting`. Where an ID might otherwise appear, it names the Plugin in `plugin_id` and the owner of the removed setting in `target`. She checks both against what she sent. The `type` field reads `plugin_installation_setting_deleted` on every successful removal, whichever kind of target was used.